**I assumed a newer self-hosted Agent Proxy would only ever be stricter about cloud calls. Ours has an `identity:` entry in its secrets file. Do I need to do anything before upgrading?**

Yes, because that assumption is wrong. When the secrets file of Claude Code's self-hosted Agent Proxy has an `identity:` entry, a newer proxy can allow cloud calls that your current one refuses. AWS writes and secret reads are among them.

Do three things first:

1. Limit the hosts in the `identity:` entry to what the proxy and sessions need.
2. Limit the grants of the proxy's cloud identity in the same way.
3. Set the variable that blocks dangerous cloud calls.

This applies to both routes, so complete these steps whether you plan to update the existing proxy in place or set up a new proxy.